"If there's a question about this invoice, reply to this email and I'll sort it out quickly." This line gives a customer who is overdue a way to raise a question, and it does so with no apology from the sender. It is the last sentence before the signature in the sample email to a repeat late payer in `firm-reminder.md`, where the invoice-chase skill of Anthropic's Small Business plugin describes it as leaving a professional out.